**Q: With workflows enabled on a Managed Agents session, which agents can a run's plan draw on, and where do I see that?**

Look at `BetaManagedAgentsSessionMultiagentWorkflowsEnabled`, the object with `type: "enabled"` that the Claude Managed Agents beta Sessions API uses when the agent can start workflow runs. Two of its fields describe the agents available to a run's plan.

`predefined_agents` is an array of `BetaManagedAgentsSessionThreadAgent` containing the full `agent` definitions of the predefined agents. These are saved agents that a run's plan can use.

`inline_agents`, of type `BetaManagedAgentsMultiagentInlineAgents`, states whether a run's plan can define inline agents. Inline agents differ from predefined ones in that they are not saved.